To keep a bicycle maker's attachment scanner small, its developer plans to delete the code path that handles plain messages, since only uploads matter to the team. That path has to stay if the scanner is the AI security server for Inference hooks, the Claude Enterprise feature that requests allow or deny verdicts, even when only the beta file checks are in use.

**Test connection** sends nothing but a test prompt. After the circuit breaker trips, its recovery checks also send only a prompt. A server that doesn't answer that recovery prompt leaves the breaker tripped until someone turns **Enforce verdicts** back on.

Both exchanges run against **Prompt verdict timeout (ms)**, which is why that field can be edited while **Check prompts and tool calls** is off. The developer keeps returning a verdict for prompts and picks a timeout the scanner can meet.